An inventory page for a construction supplier's IT team should show how Claude Enterprise is arranged: roles, groups, settings in force, plus installed add-ons and linked outside tools. The developer assumed this would take three or four permissions and a request to the primary owner.

One scope on an Enterprise Admin API key covers the list. `read:compliance_org_data` reads organization metadata (names, types, roles and groups), effective settings and security posture through the Compliance API. It also allows calls to every `GET` endpoint of the Plugins API and every `GET` endpoint of the Connectors API, which is in beta.

Because it is a Compliance API scope, an organization owner can select it for a key in their own organization. The condition to remember is that the scope, including its plugin and connector reads, works only while the Compliance API is on.